**Same rulebook, different email every time**

Ingrid sorts incoming tenant emails for a property manager. Each Claude API request pairs one long, unchanging rulebook with one new email, and no conversation carries over. She added the top-level `cache_control` field and still sees the rulebook processed from scratch.

That field enables automatic prompt caching, which puts its breakpoint (the marker for how much of the prompt to cache) on the last block of the request. Here the last block is the email, which differs every time. When requests share only a static part of the prompt, automatic caching is not enough on its own.

She needs an explicit breakpoint at the end of the static content. In Python:

```python
system = [{"type": "text", "text": rulebook, "cache_control": {"type": "ephemeral"}}]
messages = [{"role": "user", "content": email}]
```

A request can carry up to four explicit breakpoints.